**Moving an API application from Claude Opus 5.5 to Claude Opus 5.6**

Migration to Claude Opus 5.6 (`claude-opus-5-6`) begins with leaving things alone. Prompts that already run on Claude Opus 5.5 should stay as they are, and an edit is justified only when you observe one of the behaviors that Anthropic documents for Opus 5.6, such as excess reading during research or tool calls made before the user hears a plan. Prompts written for a model older than Opus 5.5 take one more step: read the Prompting Claude Opus 5.5 guide first.

The Opus 5.6 prompting patterns target applications that call the Claude API directly. Claude Code assembles its own requests and prompts, so the snippets don't need to be pasted into Claude Code itself. Claude Code can still do the editing of your application's prompts for you, through this command:

```text
/claude-api update my prompts for claude-opus-5-6 using https://platform.claude.com/docs/en/build-with-claude/prompt-engineering/prompting-claude-opus-5-6. Only fix behavior that I confirm.
```

The final sentence of that command matches the migration principle, because it limits changes to behaviors you have confirmed.

One setting deserves a fresh look even when the prompts stay fixed. Effort, the main control for how much the model thinks, does not carry over exactly: a given level yields a different amount of thinking on Claude Opus 5.6 than on Claude Opus 5.5. Run several levels on your own tasks, `low` among them, and compare quality, token counts, and cost per task before settling on one.